**Our product owner said no workflow runs, period. Once I switch them off on our Claude Managed Agents agent, do I have to repeat that on every later update?**

You don't. On a `multiagent_20261001` agent in Claude Managed Agents (beta), dynamic workflows are on by default, so disable them explicitly:

```
workflows: {"type": "disabled"}
```

This is the right setting when workflows are unwanted, as in your case, and also when the agent's cost should stay down. Later updates that leave `workflows` out keep it off, so you can change the system prompt or tools without restating it.

Watch for one exception: an update that sends `workflows: null` enables workflows again. If your update code fills unset fields with null, make it omit `workflows` or send the disabled value.